**`InputRequiredTask.inputRequests` (MCP Tasks extension)**

`inputRequests` is the payload field of `InputRequiredTask`, the shape of a task that is waiting for client input in SEP-2663, the Model Context Protocol (MCP) Tasks Extension proposal created 2026-04-27. It contains server-to-client requests that need to be fulfilled during task execution. Its keys are arbitrary identifiers that match each request to its response. In TypeScript:

```ts
export interface InputRequiredTask extends Task {
  status: "input_required";
  inputRequests: InputRequests;
}
```

SEP-2663 is Final and stands as a historical record, while the current specification defines authoritative requirements.